**Claude desktop app 1.1.4173 and monitored Cowork sessions**

Version 1.1.4173 of the Claude desktop app is the earliest one on which a Cowork session running on a user's computer can be tracked through OpenTelemetry (OTel) events. Before planning such a rollout, an administrator should check the installed app versions and confirm that the organization is on a Team or Enterprise plan. Those are the plans that include Cowork monitoring, the feature that exports these events.